After rolling out several skills to the staff of an accounting firm, a training lead wants to see, day by day, which skills get used, and then to slice that by product, by team and by person.

In the Claude API's beta Analytics API, `BetaAnalyticsSkillActivity` holds per-skill activity data for a given day. The dimension for splitting it is `BetaAnalyticsSkillGroupBy`, which has three values:

```
BetaAnalyticsSkillGroupBy = "product" or "rbac_group_id" or "user_id"
```

Each of his questions has a matching value. `"product"` groups skill activity by product, `"rbac_group_id"` groups it by group, and `"user_id"` groups it by user. Skill activity offers `"product"` as a grouping, which the chat project grouping type, `BetaAnalyticsProjectGroupBy`, does not.